**`agent/custom_scripts/listeners/`**

The `agent/custom_scripts/listeners/` directory holds the listeners (event-driven scripts) of the email-agent demo in Anthropic's claude-agent-sdk-demos repository, with one TypeScript file per listener. The shared type definitions sit one level up, in `agent/custom_scripts/types.ts`, and a listener file brings them in through the relative path `"../types"`.

```
agent/custom_scripts/
├── listeners/
│   ├── boss-urgent-watcher.ts
│   ├── daily-summary.ts
│   ├── package-tracking.ts
│   └── auto-archive-newsletters.ts
└── types.ts
```

```typescript
import type { ListenerConfig, Email, ListenerContext } from "../types";
```